**Streamed JSON stopped halfway with a refusal and no backup model stepped in**

*I thought server-side fallback always continues on the same stream. I have a JSON output format set and a model later than Claude 5.5.*

Not always. The Claude API's server-side fallback beta (header `server-side-fallback-2026-07-01`) has two schema-related exceptions that exist only on streams. Both apply when the requested model or a fallback model is later than Claude 5.5.

Yours is the first: the request has a JSON output format (structured outputs) and the stream has already delivered text. The second concerns strict tool use, when the refusal cuts off a strict tool call.

In either case the API makes no further fallback attempt, so your stream handler needs to deal with the refusal itself.